Someone looking for agent.yaml templates for the Managed Agents API finds them in `managed-agents/`, while customer-hosted MCP server source that is runnable with npx/uvx belongs in `servers/`. According to the README, that second folder is where servers for customer-private data, such as FHIR and claims feeds, will live as runnable packages. The plugin is in `plugins/healthcare/`, and `.claude-plugin/marketplace.json` completes the top level. This is the layout of anthropics/healthcare, the Claude for Healthcare repository.